**I'm building a RAG bot over our internal knowledge base. Right now I dress up each retrieved snippet as a document to get Claude to cite it, which feels hacky. Is there a cleaner way?**

Search result content blocks on the Claude API are meant for this. They enable natural citations for RAG (retrieval-augmented generation) applications. Your tool returns search results with proper source attribution, and Claude automatically cites those sources in its responses. The citation quality matches that of web search. The feature eliminates the need for document workarounds in custom knowledge base applications, so your retrieval tool can return search results directly and you can retire the wrapping step.